**What to use up before a paid Claude plan ends**

A person who cancels Claude Pro, Max, or Ultra and expects to return someday shouldn't assume that everything will be waiting for them. Unused limit resets are one item with no such assurance, because Anthropic makes no guarantee that they'll be there after resubscribing. The recommended step is to spend those limit resets while the plan is still running.